The zoom-meeting-sdk-windows skill, from the partner-built Zoom plugin in anthropics/knowledge-work-plugins, sorts its documents about the Zoom Windows Meeting SDK into four folders under `meeting-sdk/windows/`:

```
meeting-sdk/windows/
├── concepts/          # Core architectural patterns
├── examples/          # Complete working code
├── troubleshooting/   # Problem solving guides
└── references/        # Reference documentation
```

Each folder holds one kind of material, and `SKILL.md` at the top level serves as the overview and navigation guide.